# How to read a skill with the Anthropic Terraform provider

The Anthropic Terraform provider manages an Anthropic organization and Claude Managed Agents resources as code. It is a public beta, and there may be breaking changes that require updates to your configuration. Its `anthropic_skill` data source reads a skill so that the rest of a configuration can use the skill's attributes.

**1. Declare the provider.** `terraform init` installs it from the Terraform Registry for any configuration that uses `source = "anthropics/anthropic"`, the only official source address.

**2. Choose how to identify the skill.** The data source has two arguments, and both are optional. The String `skill_id` takes the skill's unique identifier, while `find_one_by` is a nested set of filter attributes.

```hcl
data "anthropic_skill" "by_id" {
  skill_id = var.skill_id
}

data "anthropic_skill" "by_filter" {
  find_one_by = {
    source = "custom"
  }
}
```

Inside `find_one_by` there is a single optional attribute, the String `source`. Setting it to `"custom"` returns only user-created skills, and setting it to `"anthropic"` returns only Anthropic-created skills.

**3. Read the results.** The read-only `id` is, like `skill_id`, a String that uniquely identifies the skill. The format and length of these IDs may change over time.

```hcl
output "newest_version" {
  value = data.anthropic_skill.by_id.latest_version_id
}
```

This output exposes `latest_version_id`, the ID of the newest Skill Version. It is the version that `latest` references resolve to, and it always has a value, since every Skill holds at least one version.